A team lead at a game studio takes over the company's Ultipa Cloud login from a colleague who has moved to another project. Before asking for any changes, he wants basic answers: which account this is, whether it is still on a trial, what its enterprise standing is, and whether operations are currently locked.

The Ultipa plugin for Claude, a Model Context Protocol (MCP) server in the Claude marketplace, has four account and status tools that line up with those questions. `get_account` returns the account. `get_trial_status` reports the trial status, and `get_enterprise_status` reports the enterprise status. `get_operations_lock` retrieves the operations lock. With the Ultipa MCP server added to Claude, he can ask these questions in ordinary language, the way the listing says the server is used.